Files, context, instructions and memory can carry over from one Claude Cowork session to the next when related tasks are kept together in their own workspace. Anthropic's product guide says these four elements persist across sessions inside such a workspace. The Claude Cowork capability that groups tasks in this way is named Projects, one of the key capabilities the guide lists.